# Reference: What the Pull Request Review Crew Produces

The pull request review crew in anthropics/claude-quickstarts is a set of Claude agents that find, prove and fix bugs in pull requests. Two of its outputs are a comment and a report.

**The comment.** A reviewed pull request receives one comment, which gives a risk rating and a fix for every bug that was proven. The crew does not merge and does not push to the author's branch, so what merges is a person's decision. The comment has a cost figure as well. The crew runs in auto mode, and when Claude Code checks commands with its own classifier instead of on the server, those requests are billed and are counted in that cost and against the caps. A step can reach its limit sooner as a result.

**The report.** `report.json` records each finding and why it stood or not.

**Where they appear.**

| Command | Location |
| :- | :- |
| `python demo.py` | The comment is printed, and the folder the demo names holds `report.json`. |
| `python /path/to/pipeline.py --repo . --base origin/main --head HEAD` | The comment and `report.json` are written to `../crew-out`. |

The `pipeline.py` command runs from the root of your own repository, after you place a `crew.toml` on the default branch. That file has only optional keys, covering how to run tests, which files no fix may edit and where the project's rules live.

**A second push.** Giving the demo's folder to `python demo.py --later FOLDER` shows the crew reviewing another push to the same pull request. Both demo commands take `--setup`, such as `cheap` or `thorough`.